**Removing `forceLoginMethod` beside `allowedAdminConsoleOrgUUIDs`**

`forceLoginMethod` is a managed setting that conflicts with API keys in Claude Code. While it's set, Claude Code doesn't start a session that has an Anthropic API key. Admins use `allowedAdminConsoleOrgUUIDs` (Claude Code 2.1.336 or later) to make a computer follow the Enterprise Admin Console when developers need such a key, so `forceLoginMethod` must be removed from that computer's managed settings. This holds whatever value it has.